The only bookkeeper at a small engineering firm touches nearly everything in a month: she adds a new customer on Monday, records a purchased machine on Wednesday and closes the period at month end. She would like one way to do this range of work in Arfiti from Claude.

The Arfiti plugin, which brings the Arfiti finance system into Claude, includes a skill for this called `arfiti-erp`. It operates the Arfiti ERP through its MCP connector. According to the plugin's listing, it posts transactions and manages customers, vendors, employees, banking, payroll, expenses, fixed assets, budgets, projects, tax and period close. Her three tasks fall under customers, fixed assets and period close. Other skills in the plugin handle one item at a time, such as a single vendor bill, while `arfiti-erp` spans these areas of the system.